An operations engineer at a bike-rental startup builds a weekly activity digest for the team. It lists who did what with Claude. Entries appear each time a colleague opens the Claude Console, but the workspace limit that the colleague then lowered never shows up. The startup uses Claude Models on Google Cloud (Anthropic managed).

The digest reads from Cloud Audit Logs, which records this offering's API activity in the Google Cloud project under the `claude.googleapis.com` service. Only requests that pass through that service are captured. Opening the Claude Console lands in the Admin Activity logs, but what the person does afterward can be missed.

To fill the gap, the engineer turns on the Compliance API and reads its Activity Feed, which is the way to record changes made in the Claude Console. The digest then draws on both: Cloud Audit Logs for API activity and the Activity Feed for Console changes.